**When a connector in a Claude organization won't receive files**

Access to a connector can be reset when the connector is removed, which matters because removal is part of the fix when one can't receive files from Claude on a Team or Enterprise plan. After taking it out, add it back and then review who can use it. For the beta file transfers feature, the place to add it back from is the connectors directory.